Working at a small startup, Gustavo is on one side of a deadlock in a Model Context Protocol (MCP) group, opposite engineers from a large company. The group's Lead has just sent the matter upward, and he worries that the person deciding will be his opponents' coworker.

When a Lead escalates, the Core Maintainer group designates one of its members to resolve the issue and report back to the group. That person should not share organizational affiliation with the parties involved. The designated Core Maintainer does one of three things: provides binding guidance, requests more information, or recommends that the full Core Maintainer group deliberate.

On timing, an escalation should receive an initial response within 5 business days, so Gustavo should expect a first reply within that window.